**Q: I want my agent in Claude Managed Agents to produce a report every morning. Do I have to host a cron job somewhere that starts the session?**

You don't need your own scheduler. Claude Managed Agents added scheduled deployments on June 9, 2026, and they run sessions on a cron schedule for you. For a morning report, set up a scheduled deployment with a daily cron schedule, and the session runs on that timetable.

If you want to hear about failures, webhooks for Claude Managed Agents have covered the deployment and deployment run lifecycle since June 30, 2026. They let you react to a failed scheduled run or a paused deployment without polling.